# Design note: placing `AnthropicGoogleCloud` behind an authenticating proxy

**Context.** Our Python services use `AnthropicGoogleCloud` from the Anthropic Python SDK. The client gives them the whole Anthropic API through Google Cloud (Messages, Models, Batches, Files, Admin and all beta surfaces), authorized with Google Cloud IAM credentials and billed through Google Cloud Marketplace. One group of services sends its traffic through a proxy that is already authenticated.

**Default behavior.** Left alone, the client derives a gateway URL and attaches a Google token. It takes the first credential source it finds in a fixed order: a `token_provider` callable that returns a GCP access token, then a `google.auth` Credentials object passed as `credentials` and refreshed as needed, then Application Default Credentials.

**Decision.** The proxied services set two arguments, where `proxy_url` holds the proxy's address:

```python
from anthropic import AnthropicGoogleCloud

client = AnthropicGoogleCloud(base_url=proxy_url, skip_auth=True)
```

`base_url` replaces the derived gateway URL for every route, so all calls go to the proxy. Operators may set it with `ANTHROPIC_GOOGLE_CLOUD_BASE_URL` instead. `skip_auth=True` exists for pre-authenticated proxies: the credential order no longer applies and the client attaches no token.

**Consequences.**

- `skip_auth` is mutually exclusive with the credential arguments, so these services pass neither `token_provider` nor `credentials`.
- `skip_auth` has no environment variable and must be set as an argument.
- `location` is required only when the client derives the base URL, so the proxied services omit it. Services that connect directly keep passing it, for example `location="us-central1"`, as an argument, because it also has no environment variable.